**My Claude Code alias resolved to an older model than I expected. What causes that?**

*I set `opus` expecting Opus 5.6, and `/status` shows an earlier version.*

A model alias in Claude Code can land on an earlier version than the one listed for your provider in three cases. The first is Amazon Bedrock, when you use Mantle or your region keeps an older version. The second is an organization restriction, meaning your organization hasn't allowed the listed version. The third applies to `opus` in particular: you saved that alias and have fast mode turned on. Check which of these fits your setup. Also note that in Claude apps gateway sessions, the gateway itself sets what `opus` and `sonnet` give you.